**Q: Reviewing pull requests that add Claude API tools is now my job. Is there a checklist for the `description` field?**

The `description` of a user-defined tool is plain text, and you can review it against four questions:

1. Does it say what the tool does?
2. Does it say when the tool should be used, and also when it shouldn't?
3. Does it explain what every parameter means and how that parameter changes the tool's behavior?
4. Does it state important caveats or limitations?

The fourth item covers things like information the tool does not return, which is worth spelling out when the tool's name leaves that unclear. A tool called `get_stock_price`, for instance, can note that it returns the latest trade price and nothing else about the company.